A seller sometimes arrives with names in hand, such as the attendees of an event, the registrants for a webinar or a set of inbound domains, and wants them qualified. Here the input is pasted or attached emails, LinkedIn URLs or domains, and no search criteria are given. The Common Room plugin, which is partner-built and published in the knowledge-work-plugins repository that Anthropic keeps on GitHub, handles this case through its prospect skill, in a procedure called List Mode.